Fly.io is hosting option A, the recommended one, in the README of the Agent Battle event server (anthropics/cwc-workshops). The README cites a stable URL, a cost of about $5 a month, deployment in minutes, a dashboard restart button and an available Tokyo region. Setup runs from the `agent-battle/event` directory:

```bash
fly launch --copy-config --no-deploy        # pick an app name; uses fly.toml
fly volumes create event_data --size 1 --region nrt
fly secrets set \
  WORKSHOP_KEY=$(openssl rand -hex 16) \
  ADMIN_KEY=$(openssl rand -hex 16) \
  MC_SEED=611578087908456433 \
  EVENT_NAME="Agent Battle — Tokyo" \
  PUBLIC_URL=https://<app-name>.fly.dev
fly deploy
```